**Q: What's the minimum I have to pass to get a user into an existing Zoom meeting from React Native, and what else can I add?**

With the Zoom Meeting SDK React Native wrapper, the method is `joinMeeting(config)`, and its config requires two fields: `userName` and `meetingNumber`. That comes from the Wrapper API Reference in the Zoom plugin, a partner-built Claude plugin in Anthropic's `knowledge-work-plugins` repository.

The reference names six optional join fields: `password`, `zoomAccessToken`, `vanityID`, `webinarToken`, `joinToken` and `appPrivilegeToken`. All four token fields and the password fall on the optional side, so the join config lists no token as required. The reference presents these fields under the heading "Join config highlights".